**Write "Proposal" when the CRM says "Proposal"**

A team whose CRM names its third stage "Proposal" should use that word when asking about deals at that stage. The reason is how requests get matched: stage and field names are matched to the ones the connected CRM uses. This holds for questions sent to Claude Tag, the @Claude added to a channel, whenever it works with CRM data on deals and accounts.